**Briefing: metrics and seasonality in the content-strategy skill**

Rankings produced by the content-strategy skill in Anthropic's Small Business plugin depend on two answers from the business owner, which Claude collects before it analyzes any sales. One is the definition of a "top performer": total revenue, profit margin, sales velocity (the speed at which items sell) or some combination. The other is whether the owner has seasonality patterns in mind. An owner without such patterns gets industry benchmarks for the business's category instead.

The chosen metric selects the top 3–5 performers. Claude also lists the bottom 3–5 slow movers as candidates for holding or repositioning, notes what is trending up by gaining momentum in the last 30 days, and notes what is losing momentum. If the data spans less than 3 months, industry seasonality benchmarks serve as the fallback, matched to a category such as retail, services or e-commerce.

Seasonality then enters in three ways. Patterns that the owner shared are used to weight the recommendations. Categories without strong user data draw on benchmarks, the skill's example being "Q1 is strong for tax services." Products that should ramp up or down in the next 30 days are flagged.

These findings shape the 30-day brief. "Seasonal opportunities" describes what arrives next month and deserves positioning now. Slow movers land in "Reposition or pause", where the owner can consider a discount, a bundle or a pause. Middle performers go to "Hold steady", staying visible with no heavy lift. "Recommended offers" suggests a bundle, discount or free-trial strategy grounded in the data.